A Claude Code plugin author who wants a worked model of an agent that coordinates complex deployments across several environments can find one in Anthropic's claude-plugins-official repository. Within the plugin-dev plugin, the plugin-structure skill offers an advanced example: an enterprise-grade sample plugin named `enterprise-devops`. Among its agent definitions is the Deployment Orchestrator Agent, stored at the path `agents/orchestration/deployment-orchestrator.md`.